"Building effective human-agent teams" (Anthropic, June 24, 2026) tells of an Anthropic engineering leader who took on a new team with a big backlog. One set of agents read all the backlog items, figured out whether anyone was working on them, and assigned a complexity score to anything unowned. The other set filtered the list to medium and low complexity items and created code changes. At the beginning, humans reviewed every agent decision and marked those requiring human input. They then taught the agents to surface such decisions directly, so that decisions with hard tradeoffs always had a human in the loop.